To keep a text view current while Claude is still writing, replace its contents with the newest streamed element. That works in the beta Claude for Foundation Models Swift package because every element already includes all the text produced up to that moment: a cumulative snapshot, as opposed to a delta holding only new text. The snapshot is read from `partial.content` inside a `for try await` loop over the stream that `streamResponse(to:)` returns.

```swift
let stream = session.streamResponse(to: "Plan a trip to Tokyo.")
for try await partial in stream {
  print(partial.content)
}
```